The bootstrap response is what an admin-hosted endpoint returns to the Claude for Office add-in to set per-user configuration. It has status `200 OK`, `Content-Type: application/json` and the CORS header `Access-Control-Allow-Origin: https://pivot.claude.ai`. The body is a flat JSON object in which every field is optional, so the endpoint returns only what differs for that user. The add-in ignores unknown keys. A field that the current add-in version doesn't read yet can therefore be included, and it takes effect once a version that reads it ships.